**Every run opens with ten minutes of setup chatter**

Reading logs from a real-estate valuation prototype, a developer notices that the agent spends its first turns discovering missing libraries and fetching them. A Claude Managed Agents cloud environment (beta, header `managed-agents-2026-04-01`) can do this ahead of time: its `packages` field maps a package manager to a list of packages, which are installed before the agent uses the sandbox.

```python
environment = client.beta.environments.create(
    name="data-analysis",
    config={
        "type": "cloud",
        "packages": {
            "pip": ["pandas", "numpy", "scikit-learn"],
            "npm": ["express"],
        },
        "networking": {"type": "limited", "allow_package_managers": True},
    },
)
```

Six keys are supported, and they run in alphabetical order: `apt` (system packages via apt-get), `cargo` (Rust), `gem` (Ruby), `go` (Go modules), `npm` (Node.js) and `pip` (Python). As in this Python example, `limited` networking requires `allow_package_managers` to be `true`, or the request fails with a 400 error.